The improve-big-cartel-shipping-and-trust skill is included in BigCartel Sales & CRO Skills - Automations.app, a Claude marketplace plugin for Big Cartel shops. Its aim is to reduce failed sales that come from unclear information. The causes it targets are unclear shipping regions, dispatch, taxes, returns, preorder delivery or trust signals.